**Edge case: what if an MCP tool argument already looks like an encoded header value?**

The client encodes it anyway. SEP-2243 (Model Context Protocol, Streamable HTTP transport, created 2026-02-04, Final) wraps Base64 values in `Mcp-Param-{Name}` headers between `=?base64?` and `?=`, which it calls the sentinel pattern. To avoid ambiguity between a real encoded value and literal text of the same shape, clients MUST Base64-encode any plain-ASCII value that starts with `=?base64?` and ends with `?=`.

The literal argument `"=?base64?literal?="` is sent as:

```http
Mcp-Param-Val: =?base64?PT9iYXNlNjQ/bGl0ZXJhbD89?=
```

Decoding that header gives back the original string, markers included. SEP-2243 does not reflect protocol changes made after finalization, which are found in the current MCP specification.